Forty product descriptions have come back from several outside writers, and the editor at a kitchenware shop senses that some no longer sound like the company. A few use the wrong product terms, and others make claims she cannot place. She has one afternoon and needs to know what to fix first.

The brand-voice-consistency-review skill, part of the Brand Tone Skills - Automations.app plugin in the Claude marketplace, reviews a batch of copy against material that the user supplies: approved voice rules, terminology and claims evidence. It identifies brand drift, prioritizes concrete revisions and keeps a transparent audit rubric. The prioritized revisions tell her where to begin, and the rubric shows the criteria used. Because the review runs against supplied material, she provides the descriptions together with the shop's approved voice rules, its term list and the evidence behind its claims.